An agency has published an early document asking the public for input, and a junior lawyer at an energy utility wants it checked line by line against company policy.

The `policy-diff` skill of the regulatory-legal plugin in Anthropic's claude-for-legal repository tells Claude to take a different route here. When the input is an ANPR (advance notice of proposed rulemaking) or an RFI (request for information), it imposes no requirements, so Claude should not run a full gap-closure diff. It should also not produce per-requirement "no gap" rows, because there are no requirements to diff against.

What the lawyer gets instead is a pre-positioning analysis: one paragraph that names the future exposure and the policies it would touch. The skill calls this its pre-rule branch, separate from the branches it uses for final rules and proposed rules.